**`MerchantAgentConfig`: fields that are prompt bytes**

`MerchantAgentConfig` (`merchant_agent/config.py`) configures the merchant agent in Anthropic's commerce-agents reference code. Its prompt-byte fields, those rendered into the static system text or tool list, are:

```
enable_analysis
require_host_approval
approval_surface
stage_shows_preview

# system switches
enable_listing_edits
enable_inventory
enable_pricing
enable_campaigns

# tool schema limits
max_items_per_change   # sets maxItems
max_search_results     # sets maximum
```

The last two count because they write `maxItems` and `maximum` into tool schemas. Changing any field listed is a redeploy and a cache miss on the next request.